To fetch a service account's workspaces from the Claude API with curl, set `$SERVICE_ACCOUNT_ID` to the account's ID and pass an `org:admin` OAuth access token as the bearer credential. In the command below, `$ANTHROPIC_API_KEY` has to hold that token, since Admin API keys do not work on this route. The `anthropic-version` header, shown with `2026-10-21`, is optional.

```bash
curl https://api.anthropic.com/v1/organizations/service_accounts/$SERVICE_ACCOUNT_ID/workspaces \
    -H 'anthropic-version: 2026-10-21' \
    -H "Authorization: Bearer $ANTHROPIC_API_KEY"
```

This command calls the endpoint named List Workspaces For Service Account.